"New compliance gap assigned to you" is the heading of the assignment message template in the gap-surfacer skill of Anthropic's regulatory-legal plugin (claude-for-legal repository). Claude fills it in for a Slack DM to the gap owner and sends it only after the user confirms a preview. The due date shown is the regulation's effective date.

```
📋 New compliance gap assigned to you

Gap: [GAP-ID] — [requirement, one sentence]
Regulation: [name + link]
Policy affected: [policy name or "new policy needed"]
Due: [reg effective date]

View full gap tracker: /regulatory-legal:gaps
```